Two nearly identical Claude clients live in a coffee roaster's subscription service. They exist because the tasting-notes call needs a different value in one HTTP header than every other call does.

One client is enough. The Anthropic Go SDK follows the functional options pattern: each function in the `option` package returns a `RequestOption`, a closure that mutates a `RequestConfig`. The same option can go to `anthropic.NewClient()` or to an individual request.

```go
client := anthropic.NewClient(
	option.WithHeader("X-Some-Header", "custom_header_info"),
)

message, err := client.Messages.New(ctx, params,
	option.WithHeader("X-Some-Header", "some_other_custom_header_info"),
)
```

Here `ctx` is a context and `params` is an `anthropic.MessageNewParams`. Every request from the client carries `custom_header_info`, except this call, where the request-level option overrides it.